Omar, an on-call engineer, had his coding agent rewrite the instructions for his incident agent, yet the open conversation behaves as before. He is working through Anthropic's "Ship Your First Managed Agent" workshop on Claude Managed Agents, and its `AGENTS.md` explains why: sessions that are already running keep what they started with.

Changes take effect on the next dashboard rerun or the next `check.py` run. At that point:

- A changed prompt becomes a new agent version.
- A changed skill folder becomes a new skill version.
- A changed `memory-seed/` folder, which holds what the team already knows, becomes a freshly seeded memory store.

To see his edit, Omar lets the dashboard rerun or runs the check, and then starts a new session.